**Do you need an API token to add a route to MCP Tunnels?**

Adding a route, changing the replica count or turning on NetworkPolicy in a Helm-installed MCP Tunnels deployment works without an API token. The reason is that the setup Job only runs on an upgrade when `api.token` is supplied; otherwise it is skipped. MCP Tunnels is in private beta. Edit `values.yaml`, then apply it with a version-pinned upgrade:

```shell
helm upgrade mcp-tunnel \
oci://us-docker.pkg.dev/anthropic-public-registry/charts/mcp-tunnel \
--version 0.1.0 \
-n mcp-tunnel \
-f values.yaml
```